**Got Y, U and V values from a Zoom frame. How do I turn them into RGB without a library?**

Integer arithmetic is enough. The Zoom plugin's Windows raw video capture guide subtracts 16 from Y (brightness) and 128 from each of U and V (the color differences), applies fixed coefficients, adds 128, and shifts right by 8 bits:

```cpp
int c = y - 16;
int d = u - 128;
int e = v - 128;

int red   = (298 * c + 409 * e + 128) >> 8;
int green = (298 * c - 100 * d - 208 * e + 128) >> 8;
int blue  = (298 * c + 516 * d + 128) >> 8;
```

Each result is then clamped to the range 0 to 255, as in `r = (red < 0) ? 0 : (red > 255) ? 255 : red;`, with the same treatment for green and blue.